**What a long-running session handles on its own**

Over many turns, a Claude Managed Agents session accumulates history that grows toward the maximum context and that repeats from one step to the next. The platform deals with both effects. As the context nears its limit, the API condenses the history automatically so that work can continue, a feature called context compaction. Repeated historical tokens are cached to cut cost and processing time, which is prompt caching. A third built-in feature, extended thinking, is already enabled by default when a session starts.